DataHub's MCP server lists tools beyond those for lineage, SQL, glossary terms, proposals and metadata editing. The DataHub plugin's entry in the Claude marketplace also shows these five:

```
get_entities
list_schema_fields
grep_documents
get_me
note_metadata_observation
```

They are part of the same tool list as `get_lineage` and `add_tags`, and AI agents use them through the same server.